**`custom3p_token_limit_reached`**

`custom3p_token_limit_reached` is an event on the `claude-desktop` stream, which holds the desktop application's own events in the OpenTelemetry export of Claude Desktop on third-party (3P). It exists in Claude Desktop 20.12914.0 or later and means that a user reached the token limit that you set. The event carries the tokens counted, the limit, and the minutes until the limit resets. A device can send it again within the same window, for example after the app restarts, so an alert should count each user once.